**The `allowed_callers` field**

`allowed_callers` is the field in a Claude API tool definition that enables Programmatic Tool Calling (PTC), where code written by Claude invokes tools from the code execution environment. Add it to each tool that should be callable from code execution. Opt in only tools that are safe for programmatic or repeated execution. PTC uses the beta messages API. The Claude Cookbook tutorial of November 24, 2025 set the field this way in Python, where `tool` is one tool definition:

```python
tool["allowed_callers"] = ["code_execution_20250825"]
```